**Splitting spend monitoring from spend control**

At a marketing agency, the controller needs to add Claude seats and set spending caps, while an account director only wants to follow how much the teams spend. Both currently email the Owner.

The Billing admin permission in a Claude Enterprise custom role serves them at different levels. View shows plan details, seat counts, invoices, billing addresses, and usage spend. Manage allows changing seats, updating payment methods, editing billing addresses, and configuring spend limits and extra usage.

Either level opens two pages in organization settings: Billing, with the plan, seats, addresses, and invoices, and Usage, with spend limits, credits, and extra usage. The Owner creates one role with Billing at "Can manage" for the controller's group and another at "Can view" for the director's group, then sets both members' roles to "Custom."